**New hire has the organization developer role on Claude Platform but can't see our "research" workspace. Our org admin never had to be added. What's different?**

The organization role decides who gets in automatically. Organization admins receive Workspace Admin access to every workspace, which is why your admin never needed an invitation. Members with the organization billing role likewise receive Workspace Billing access everywhere.

Organization developers and organization users inherit nothing in the additional workspaces you create. Each one has to be added explicitly, workspace by workspace, so have an admin add your new hire to "research".

On Claude Platform on AWS and Claude Models on Google Cloud (Anthropic managed), you don't assign members or workspace roles, because the cloud provider's IAM controls who can call the API in a workspace.